**Q: Hostinger Connector login options? Browser only, or is there a token?**

Both exist. The Hostinger Connector plugin for Claude Code accepts two ways of authenticating. The first is a browser sign-in using OAuth, which happens the first time you use the plugin. The second is to set a token named `HOSTINGER_API_TOKEN`, which you obtain from hPanel. These are alternatives, so you choose one: sign in through the browser on first use, or supply the hPanel token. In either case, Claude works through Hostinger's remote MCP server, and no local server has to be installed on your machine.